**There's a remote MCP server with tools I want Claude to use. Do I need to build and host an MCP client in between?**

You can skip that piece. The MCP connector on Claude Platform links Claude to remote MCP servers so that Claude can call the tools those servers offer, and it does this without you running an MCP client of your own.

Compare this with custom tools, another way to give Claude tools. With a custom tool, Claude asks for a call, and your code runs it and returns the result. When the tools already live on a remote MCP server, the MCP connector is the feature that fits, because it makes the connection between Claude and that server.